Of the fields that configure `mcp-proxy`, the proxy in the Claude Enterprise MCP tunnel stack, `routes` is the one an operator cannot leave out. It has no default value. The field is a map whose keys are route names and whose values are addresses written as `scheme://host:port`. Each address stops at the port, since a path is not permitted. The remaining `mcp-proxy` fields are optional.